An MCP server can publish the local directory `./skills/refunds` at the URI `skill://acme/billing/refunds/SKILL.md`, because the skill path is declared separately from the directory on disk. In the same way, `./skills/git-workflow` can appear at `skill://git-workflow/SKILL.md`. The Skills Extension proposal for the Model Context Protocol, SEP-2640 (created 2026-04-23), sketches this for a Python server SDK, as a non-normative illustration, with a decorator named `@server.skill` that takes the skill path:

```python
@server.skill("acme/billing/refunds")
def refunds():
    return Path("./skills/refunds")

@server.skill("git-workflow")
def git_workflow():
    return Path("./skills/git-workflow")
```